**Q: My MCP server's tools call our internal booking system's API. Can I forward the OAuth token that Claude sends me and reuse it there?**

No. The OAuth access token that Claude sends is only for your MCP server, and the MCP specification forbids passing it on to another API. Plan for a separate secret for any other API that your tools call. In your case, the MCP server should hold its own API key for the booking system and use that key when the room booking tools make their calls. The person's access token stays at the MCP server, where it tells your code who is making the request.